`ScheduleWakeup` is a Claude Code tool, typed in the TypeScript Agent SDK as `ScheduleWakeupInput`, that sets up a one-shot wake-up: once a delay has passed, the supplied `prompt` fires. The self-paced `/loop` command is built on this tool. The delay goes in `delaySeconds`, and the runtime clamps that number to a range of 60 to 3600 seconds.

```typescript
const input = {
  delaySeconds: 300,
  reason: "Wait for the build to finish",
  prompt: "Check whether the build passed",
};
```